Service account keys for the Claude API can be created by organization admins alone. Personal keys scoped to the organization are open to a wider group: both organization developers and organization admins. The default workspace is a special case, as it has no member list. Organization developers and admins can therefore create personal keys and legacy workspace keys in it.